**Compaction can add turns**

Compaction in the Claude API (the `compact_20260112` context edit, beta `compact-2026-01-12`) lowers context size by summarizing history, but it did not shorten the run in the Claude Cookbook demo of March 20, 2026. The compacted run took 7 turns, against 5 for the baseline with no context management. After the summary replaced the earlier conversation at turn 4, the research agent called the demo's `search_files` tool twice, on turns 5 and 6, and gave its final answer on turn 7.